Flashcard-generation jobs at a language-learning company identify themselves as `cards:spanish`, `cards:korean` and so on. To let them all reach the Claude API, a developer typed `cards:` as the allowed beginning, and every job was turned away.

The field in question is `subject_prefix`, the matcher in a Workload Identity Federation rule that tests the `sub` claim of the identity provider's JWT before Anthropic mints an access token. Despite its name, it is an exact comparison by default, so `cards:` matches only a `sub` that is precisely `cards:`. A trailing `*` turns it into a prefix match, where `sub` must start with the characters before the `*`:

```json
"match": { "subject_prefix": "cards:*" }
```

Both forms are case-sensitive, so `Cards:korean` still fails. To admit one job alone, leave off the `*` and write `cards:spanish`.